**Q: Our team notes say that one Claude model can reuse another's thinking blocks only on certain platforms. We run on Amazon Bedrock. Do we need separate switching logic?**

Your notes are out of date. Mid-conversation model switches treat preserved thinking the same way on every platform. If one model reads another model's `thinking` blocks, it does so wherever both models are offered, and that includes Amazon Bedrock and Microsoft Foundry.

The question for your routing is about the model pair: does the model you are switching to read blocks from the model that produced them? After that, confirm that your platform offers both models. A per-platform list of where the pair works can be removed. The account rules for preserved thinking are separate and still apply.